One worker is what the demos in anthropics/commerce-agents run, and the reason is where they keep their state. Sessions, shopping carts and staged changes (merchant writes waiting for a person's approval) are all held in a single process's memory. The code that holds them is `demo_common`, the host code shared by the retail, travel, telecom and entertainment example APIs.